Why would a month-long query to the Usage and Cost Analytics API, a Claude Platform beta, return just one row? The request asked for no breakdown. The API produces a row for each combination of the dimensions being grouped, and a query with no grouping and no time buckets gets a lone row summing the entire date range. Two parameters split that total into more rows: `group_by[]` divides it by dimension, such as `model`, and `time_bucket_width` divides it by time.